**Change plan: cutting members over to a replacement MCP tunnel**

*Summary.* Our Claude Enterprise MCP tunnel shows the banner "This is a beta tunnel", so it will be replaced by a new tunnel. The new tunnel comes with a new domain, which changes the URL of every connector (the entries in **Organization settings > Connectors** that members connect to). Members will therefore have to connect again.

*Sequence.* The seven steps run in this order:

| Step | Action | Who |
| --- | --- | --- |
| 1 | Set up the new tunnel | Operator |
| 2 | Add the new connectors | Owner |
| 3 | Connect to the new connectors | Members |
| 4 | Remove the old connectors | Owner |
| 5 | Stop the old install | Operator |
| 6 | Archive the old tunnel | Owner |
| 7 | Delete the old credentials | Operator |

*Step 1.* The new install is named `mcp-tunnel-3` wherever the Helm or Docker Compose setup says `mcp-tunnel`. It gets its own directory, runs alongside the old install, and is finished once the test tool call is done.

*Steps 2 to 4.* An Owner adds whichever connectors weren't added during setup. The old connectors remain in place while members reconnect. After members have connected, an Owner removes every custom connector that targets the old domain.

*Irreversible action.* Archiving in step 6 is permanent. The Owner identifies the tunnel by its old domain and selects **Archive** in the three-dot menu, after the old install has been stopped. The old tunnel has no connect tokens or setup tokens, so none need revoking beforehand.